**Every employee has a different username. Do I need a separate profile per person to allow their own documents folder in Claude Desktop on 3P?**

One profile is enough. In `allowedWorkspaceFolders`, the managed setting that lists which folders users of Claude Desktop on third-party (3P) may attach, a leading `~` expands to each user's home directory. An entry like `~/Documents/Claude` therefore gives every user their own root across the fleet. A path can also reference an environment-variable token, but only from a fixed set, such as `%OneDrive%` or `%USERNAME%`; the configuration reference lists them. An entry that uses any other `%VAR%` adds no folder, and neither does an entry whose variable is unset on that device.